Claude can help decide between webhooks (updates delivered by the API provider) and polling (repeated calls by the client), according to Anthropic's guide "How to integrate APIs seamlessly" (October 27, 2025). The guide says Claude can analyze a developer's specific use case and the constraints of the API, then recommend the approach that fits the requirements. The recommendation may be a hybrid strategy that combines both methods.